The Jump connector gives Claude read-only access to a user's meeting data, contacts and documents. Jump, listed in the Claude marketplace as an AI platform for advisors and financial professionals, limits this to the same data the user already sees in Jump. All access is scoped to the user's authenticated Jump account, and according to the listing, nothing is created, changed or deleted.